# Worked Example: Wording an Edit-and-Publish Flow

This example applies the copy rules of Anthropic's frontend-design skill (in the claude-plugins-official repository) to a hypothetical screen where a person edits an item and publishes it.

**The save button.** A CTA, or call to action, is the control that prompts a person to do something. The skill makes active voice the default and says a CTA states exactly what happens when it is used. The button therefore reads "Save changes," not "Submit."

**The publish step.** A second button says "Publish." After it is pressed, a toast appears, which is a brief confirmation message. Under the skill's rule that an action keeps the same name through the whole flow, the toast says "Published." The reasoning is that an interface's vocabulary is signposting for someone navigating the product, and that cohesion and consistency are how people learn their way around.

**When publishing fails.** The skill treats failure as a moment for direction, not mood. The error message explains what went wrong and how to fix it, speaking in the interface's voice rather than a person's. It contains no apology and is never vague about what happened.

**Before anything exists.** A list with no items yet falls under the same principle. In the skill's words, "An empty screen is an invitation to act."

**Final read.** Every string is then checked for tone. The skill asks for conversational copy with plain verbs, sentence case and no filler, matched to the brand and the audience. Each written element should do exactly one job.